Losing some features, and possibly having Access Transparency (the record of Anthropic personnel access to covered data) switched on for good, are consequences of a step that can never be taken back. Unlike getting access and using customer-owned storage, this step isn't required for the Enterprise Frontier Safeguards (EFS) beta on Claude Platform. The step is attaching a customer-managed key.